`**Consents repository:**` and `**Consent format:**` are two entries under `## Board & Secretary` in the config of Anthropic's claude-for-legal corporate-legal plugin. The cold-start-interview skill has Claude fill them from the user's repository of executed written consents or from uploaded seed consents. Claude extracts the house resolution language, the recital structure (WHEREAS / NOW, THEREFORE depth and style), the authorisation language that delegates to officers at the end, counterparts and electronic signature language if present, and the signature block format.